The **Unconfigured third-party apps** setting influences what happens when people open the Claude Console for Claude Models on Google Cloud (Anthropic managed). A Google Workspace or Cloud Identity administrator finds it in the Google Admin console under **Security > Access and data control > API controls > Settings**. Unless its value is **Allow users to access any third-party apps**, Google can block people where it would otherwise show the consent screen. Separately, an administrator who restricts Google services might need to allow the Claude Console app as well.